A plumbing-dispatch company is writing a handover note about its two Claude reporting credentials. The developer can find one of them in the Claude Console but not the other, and the one he finds shows no permissions to pick from.

The two Compliance API key types are managed in different places:

| Key | Where to manage it | Scopes |
| --- | --- | --- |
| Compliance Access Key | **Keys** section of the API settings page in claude.ai (**API** under **Organization settings**) | Listed in the **Scopes** column |
| Console Admin API key | Admin keys page, `platform.claude.com/keys/admin-keys` | None selectable |

The missing credential is the Compliance Access Key, so the note should send readers to claude.ai both to read its scopes and to delete it. The Console Admin API key is listed and deleted on the Claude Console's Admin keys page.